Connectors in Claude Cowork let it work directly with a user's systems, such as Google Drive, Brex, or Slack. They are set up by navigating to Customize → Connectors in Cowork. The user controls the permissions and the access that Cowork has. In vendor negotiation prep, for instance, the Google Drive connector pulls the signed agreement from the procurement folder.